# Questions about file checkpointing in the Python Claude Agent SDK

**How is the feature switched on?**
Pass `enable_file_checkpointing=True` to `ClaudeAgentOptions`. Developers coming from TypeScript will know it as `enableFileCheckpointing: true`. Once on, it tracks file changes so they can be rewound.

**Is that option enough to obtain checkpoints?**
No. Checkpoints are user message UUIDs, and receiving them in the response stream requires `extra_args={"replay-user-messages": None}`. The TypeScript form is `extraArgs: { 'replay-user-messages': null }`.

**Why does the capture line test `not checkpoint_id`?**

```python
async for message in client.receive_response():
    if isinstance(message, UserMessage) and message.uuid and not checkpoint_id:
        checkpoint_id = message.uuid
    if isinstance(message, ResultMessage) and not session_id:
        session_id = message.session_id
```

The test keeps the first user message's UUID and prevents later messages from overwriting it. Only a prompt sent by your app to start a turn is a checkpoint. User messages holding tool results have UUIDs as well, and those are not restore points. The session ID comes from `ResultMessage.session_id`.

**What does a rewind look like after the stream has finished?**

```python
async with ClaudeSDKClient(
    ClaudeAgentOptions(enable_file_checkpointing=True, resume=session_id)
) as client:
    await client.query("")
    async for message in client.receive_response():
        await client.rewind_files(checkpoint_id)
        break
```

**Why send an empty string?**
It opens the connection to the resumed session.

**Can the resumed client omit the checkpointing option?**
No. Enable it on the resumed session's options too, and keep the `rewind_files()` call inside the `receive_response()` loop, followed by `break`.